**I asked Claude Tag in Slack for "a doc" about our thread and it wasn't what I had in mind. What am I doing wrong?**

The request left out the format and the length, so Claude had to guess. With Claude Tag, "a doc" gets you a guess, while "a one-pager with a decision section" gets you the document you intended.

State both things in the prompt. This one names the format (a decision doc), the length (one page), and the contents:

```text
@Claude turn this thread into a one-page decision doc: what we decided, the options we rejected, and why.
```

The same habit applies to shorter outputs. For a customer reply, add a limit such as "Keep it under 150 words."